**Q: Our Claude API organization has HIPAA readiness on. A feature is listed "No" for HIPAA, yet my request went through without complaint. Fine to send patient data?**

No. With HIPAA readiness enabled, protected health information (PHI) must stay out of every feature marked "No" for HIPAA, whatever the API does with the request. Sometimes it refuses with a `400`:

```json
{
  "type": "error",
  "error": {
    "type": "invalid_request_error",
    "message": "The requested features are not available for HIPAA-configured organizations: code_execution."
  }
}
```

Other times it doesn't. The browser use tool (`/v1/messages` with the `browser` toolset) isn't covered under HIPAA readiness, and requests that include it are not blocked. If you do get the error, remove the features it names and retry.